**Q: What does a single event actually look like when I list a Managed Agents thread? Is the message text a plain string?**

In the sample response for the Claude API's beta List Session Thread Events endpoint, the text sits inside an array of content blocks instead of a top-level string. Both sample events have four fields: `id`, `type`, `content` and `processed_at`. Here is the first one:

```json
{
  "id": "sevt_011CZkZGPp1iBcp4kaQSihUm",
  "content": [
    {
      "text": "Where is my order #1234?",
      "type": "text"
    }
  ],
  "type": "user.message",
  "processed_at": "2026-03-15T10:00:00Z"
}
```

The outer `type` identifies the event: `user.message` here, and `agent.message` for the agent's reply in the same sample. The inner `type` of `text` describes the content block, and `processed_at` is the timestamp by which events are ordered.